**Five asks, one connector**

If five current Claude Enterprise members each ask once for the same connector, one view shows a single row and another shows five. The single row, with its `pending`, `approved` or `denied` status and its decider, comes from `GET /v1/organizations/connector_requests` or `GET /v1/organizations/connector_requests/{directory_connector_id}`. The five rows come from `GET /v1/organizations/connector_requests/{directory_connector_id}/requesters`. Both views cover current members only. They're served by the Admin API's Connectors API, a beta that requires `anthropic-beta: ce-connectors-2026-09-16` and isn't offered to organizations with HIPAA readiness enabled.